MCP tunnels don't share one release status across Anthropic's products. The feature gives Claude a path to a Model Context Protocol (MCP) server in a private network. On Claude Platform, which covers apps and agents built with the Messages API or Managed Agents, it is in research preview. In Claude Enterprise, which covers an organization's members working in claude.ai, it is available.